# How to organize development around Claude Code, following Rakuten's practice

These steps follow what Rakuten did, as reported in Anthropic's customer case study on the company.

1. **Redesign the workflow.** Rakuten did not retrofit its existing processes with AI. It rebuilt its development workflows around Claude Code's capabilities.

2. **Use Claude Code throughout the lifecycle.** Rakuten's engineers have it write unit tests, mock APIs, build components, fix bugs and generate documentation.

3. **Start with tests.** Test-driven development means producing tests first and then code that passes them. Diego Mateos, Senior Machine Learning Engineer at Rakuten, said: "I wasn't naturally using test-driven development before, but Claude Code makes it so easy. It generates comprehensive tests instantly, then builds features that pass them."

4. **Add AI-powered code review.** At Rakuten this workflow provides instant feedback on pull requests, the proposed code changes that await review.

5. **Develop in parallel.** Rakuten's teams run multiple Claude Code sessions simultaneously to eliminate bottlenecks and accelerate feature delivery.

6. **Onboard with Claude.** New team members at Rakuten use Claude to understand complex codebases and architectural decisions.

7. **Invite non-engineers, and supply context.** Rakuten asked non-engineers to use Claude Code as well. Yusuke Kaji, General Manager of AI for Business, said the terminal interface lets colleagues from non-technical roles contribute to coding projects without directly editing code. He attached a condition to the safety benefit: "With appropriate context and coding guidelines, Claude Code acts as a safety guardrail."